A photographer expects several client calls on Saturday and wants to answer them himself. He asks whether the service that normally screens his calls can be stopped for a while and started again, and whether he can check on its state.

He uses Popcorn, a plugin in the Claude marketplace that connects a phone number to Claude. Its Popcorn Assistant makes calls, screens spam and takes messages. The plugin's tool list includes `pause_assistant` and `resume_assistant`, whose names match the stop and restart that he wants, along with `get_assistant_status` and `get_assistant_stats`. Two more tools concern the account: `get_data_usage` and `list_numbers`. The Popcorn listing gives these six tools by name, alongside its tools for placing and reviewing calls.